Devon, a robotics hobbyist, wants to send his drone's footage into a video call as though it came from a webcam. He has never used Zoom's Windows video library and would like working code to learn from.

The official samples for the Zoom Video SDK for Windows live at github.com/zoom/videosdk-windows-rawdata-sample. The Zoom plugin's video-sdk/windows skill says to start with VSDK_SkeletonDemo, a minimal session join. For Devon's goal, the next one is VSDK_sendRawVideo, which injects custom video as a virtual camera.

The repository also contains VSDK_getRawVideo (capture YUV420 video frames), VSDK_getRawAudio (capture PCM audio), VSDK_sendRawAudio (inject custom audio as a virtual mic), VSDK_CloudRecording (cloud recording control), VSDK_CommandChannel (custom command messaging) and VSDK_TranscriptionAndTranslation (live captions).